**What are the reference architectures in Anthropic's financial services agent guide actually supposed to give us? And are they only relevant to big multi-agent builds?**

They apply at both ends of the range. According to Anthropic's financial services guide to building autonomous AI agents, the reference architectures are blueprints that financial institutions can use to deploy Claude-powered AI agents. The guide says the agents built from them are meant to be "secure, scalable, and seamlessly integrated" with the institution's existing technology landscape. It states that this holds whether an institution is beginning with a focused single-agent deployment, which handles one specific use case, or growing into a sophisticated multi-agent ecosystem, where specialized agents work together. The guide presents these architectures in the context of Claude in Bedrock.